Consider two organizations on Claude Platform, both with the beta Safety Cases API available, where only one sits under a parent organization. In the one with a parent, certain keys besides the Console Admin API key can read that organization's Safety Cases and Safety Notices, though not those of any other organization. In the standalone one, the same kind of key cannot read them. The keys in question are those holding the `read:org_audit` scope.